How can the builder of a grant-writing assistant prove that a nonprofit client, rather than the builder, is charged for a Claude request? Experimenting on a real client's account is a poor way to find out.

Linked billing, in beta on the Claude API, bills requests to the Claude organization of a customer who has approved the developer's OAuth app. The flow is tried first on a test customer, which is a second Claude organization that the developer owns. Having two organizations lets the developer check which one pays.

The test customer has a condition to meet: it must pay Anthropic directly, either through invoiced billing or through credit that can pay for these requests. A freshly created second organization needs one of those arrangements before it can play the client's part.